**Q: I already gave my target study hours during the cold-start interview for Anthropic's Law Student plugin. The study plan just uses that number without asking again, yes?**

No. The `study-plan` skill in anthropics/claude-for-legal forces a life-context sanity check even when target hours were captured at cold-start, the plugin's first-run interview. Its reasoning is that the profile records what you said, while the check tests whether it's sustainable. After you give weekly hours, the skill has Claude ask about job, family, commute, workouts, therapy, clinic and other commitments, then call the load realistic, tight or unsustainable. If the check produces a lower number, the plan uses the lower number and notes the adjustment in the `confidence_flags` block.